One lockfile cannot serve two workspaces. A lockfile for the `ant` CLI's `ant apply` records the organization and workspace where its Claude API resources live, and the command rejects it when your credentials resolve somewhere else. A team that applies to, say, a staging workspace and a production workspace therefore keeps a separate lockfile for each. To choose the right one for a run, in place of the default search upward from the current directory, pass `--lock-file <path>`.